**Why the audit collector follows the gateway's stream**

Audit evidence in the openshell-policy reference in claude-quickstarts comes from the gateway's event stream when running on NVIDIA OpenShell 0.1.2's docker driver, because no log file exists to read. The supervisor container has a read-only root filesystem, so `/var/log/openshell-ocsf.*.log` could not be created there, nor from the workload container. The setting meant to produce those OCSF JSON files, and which yielded none, is `ocsf_json_enabled`.